# Worked example: which line is higher at month 48?

This example traces one exchange from the Claude Cookbook zoom-tool recipe (November 22, 2025), written with the Anthropic Python SDK's beta `tool_runner`. The near-tie question was tuned for claude-fable-5. The chart has six product lines, and the question reads: "At month 48, which product line has the higher value: Widget-A or Widget-E?" The data says Widget-E, by about 26 units, or roughly 8 pixels.

**Without a tool.** A plain Messages call produced a confident "Widget-A", describing the nearby crossing as already past. Across 40 recorded runs, the model chose wrongly 36 times.

**With a tool.** The model received `zoom`, which returns a magnified crop of a pixel rectangle. No coordinates were suggested. It looked at the whole chart, located the area that needed inspection, and made two calls, the second tighter than the first:

```
[Tool] zoom({'x1': 980, 'y1': 230, 'x2': 1120, 'y2': 360})
[Tool] zoom({'x1': 1025, 'y1': 270, 'x2': 1075, 'y2': 320})
```

It then answered "Widget-E". With the tool available, all 40 of 40 runs were correct. The pattern works because Claude sees the full image first and decides for itself when and where to re-read it magnified.

**Reading the answer.** With `final` as the last message, the code gathers all text blocks:

```python
answer = "\n".join(block.text for block in final.content if block.type == "text")
```

Taking only the last block would be unsafe, since long replies can come in several blocks and the answer may sit in an earlier one.

**What it cost.** Each of the two zoom calls added a model round-trip, and each returned image used visual tokens. The better accuracy on this detail-bound question came with higher latency and token usage.